# Code review: a production call to a custom Agent Skill (Python SDK)

A pull request sends a Claude API Messages request with a custom Agent Skill, an uploaded folder of instructions and scripts. It sets this value:

```python
container = {
    "skills": [{"type": "custom", "skill_id": "skill_01AbCdEfGhIjKlMnOpQrStUv"}]
}
```

**Comment 1: the version is missing.** Leaving out `version` behaves like `"latest"`: each request runs the Skill's newest version. If anyone in the workspace uploads a version, the production agent changes immediately. That behavior is convenient while iterating in development, but a deployed service should pin a specific version so Skill updates never alter it.

**Comment 2: where the ID comes from.** Take it from the create-version response or from the List Skill Versions API. A version ID is always a string. If it moves into a JSON or YAML config file, quote it even when it looks numeric.

**Comment 3: Skill errors are unhandled.** Catch `anthropic.BadRequestError`, deal with the cases whose message mentions a Skill, and re-raise everything else so unrelated bad requests still surface.

The revised code:

```python
client = anthropic.Anthropic()

try:
    response = client.messages.create(
        model="claude-opus-5-6",
        max_tokens=4096,
        container={
            "skills": [
                {
                    "type": "custom",
                    "skill_id": "skill_01AbCdEfGhIjKlMnOpQrStUv",
                    "version": "skver_01AbCdEfGhIjKlMnOpQrStUv",
                }
            ]
        },
        messages=[{"role": "user", "content": "Process data"}],
        tools=[{"type": "code_execution_20250825", "name": "code_execution"}],
    )
except anthropic.BadRequestError as e:
    if "skill" in str(e):
        print(f"Skill error: {e}")
    else:
        raise
```

The `tools` entry is needed because Skills require the code execution tool.